A typo in the path of a stored document can be fixed without deleting and recreating it in Claude Managed Agents (beta). The document, called a memory, lives in a memory store and has an ID beginning with `mem_`. A `POST` addressed to that ID carries the corrected `path`, and it may carry new `content` alongside the path or instead of it:

```
POST /v1/memory_stores/{memory_store_id}/memories/{memory_id}

{"path": "...", "content": "..."}
```

This request is UpdateMemory, the one operation for renaming, moving and editing.